**Project and workspace ID in the path when archiving an agent**

Three values are needed to build the Google Cloud address for archiving a Managed Agents agent: the project, the workspace ID and the agent ID. All three are written into the URL path on the host `claude.googleapis.com`, and the request method is POST:

```
POST https://claude.googleapis.com/v1/projects/$ANTHROPIC_GOOGLE_CLOUD_PROJECT/locations/global/workspaces/$ANTHROPIC_GOOGLE_CLOUD_WORKSPACE_ID/invoke/v1/agents/$AGENT_ID/archive
```

This is how the beta Archive Agent endpoint is reached on Google Cloud (Anthropic managed).